`TextBlockParam` with `.cache_control(CacheControl::ephemeral())` marks a block of text for prompt caching in the beta Rust SDK for the Claude API. To cache a long system prompt, wrap the prompt in `TextBlockParam::new(...)`, set the cache control on that block, and pass it to `params.system()` inside an array. Both types come from `anthropic::types::messages`.

```rust
use anthropic::types::messages::{CacheControl, TextBlockParam};

let system = TextBlockParam::new(long_system_prompt).cache_control(CacheControl::ephemeral());
let message = client.messages().create(params.system([system])).await?;
```